To send a support ticket from a broad category down to a narrower one with Claude, every level of the decision needs classifiers of its own. That in turn requires the intents to be arranged beforehand, with general categories as parents and specific ones beneath them. So the taxonomic tree comes first and the series of classifiers second. Together they form a hierarchical classification system, and the level-by-level flow that it allows is called cascading routing.